The developer of an invoicing backend is tired of Go checksum failures in her agent's builds. Her workaround is an instruction telling the agent to switch off the check for whatever domain triggers the error, no matter who runs it.

In a Claude Managed Agents (beta) cloud environment with `limited` networking, `sum.golang.org` returns a 404 for modules outside those it fully serves, which are most modules on well-known public hosts. The Go settings `GOPRIVATE` and `GONOSUMDB` get past the failure because they stop Go from verifying a module against `sum.golang.org`. For that reason they should be used only for hosts she trusts.

She replaces the blanket instruction with a fixed command naming her company's own host:

```bash
go env -w GONOSUMDB=go.example.com
```

That command alone is enough when `proxy.golang.org` has the version cached. Unfamiliar domains stay out of both settings.